Whether a sandbox shares the host machine's loopback or gets a separate one depends on the operating system. Under Linux, the sandbox receives its own loopback instead of the machine's. Under macOS with `network.allowLocalBinding` on, and equally under Windows (alpha) with loopback open, sandboxed commands can reach services listening on the machine's loopback. These are the platform behaviors of Anthropic Sandbox Runtime (srt).